To test continuation cheaply, a QA engineer on a flashcard app sets `max_tokens` very low, forces Claude to stop after a sentence, and asserts that every response can be picked up again. The assertion fails on some runs.

The test expects more than Resumable Messages promises. In this beta feature (header `resumption-2026-10-08`), a resumption token lets a later request continue a stopped turn, but a stop doesn't always come with one. A short response might not get a token, which matches what the engineer sees. A compaction request never gets one. Further conditions can prevent a token too, so no checklist of request properties proves that one will appear.

A better test covers both outcomes. When a `max_tokens`, `server_timeout` or `pause_turn` stop has no token, the `resumption` field in `stop_details` has the type `unavailable`, and the app should handle that case separately.